**Receiver choice changes User OAuth behavior in Rivet**

How User OAuth behaves in a Zoom Rivet application is not fixed: it varies with the receiver that the application uses. The Rivet SDK skill, part of the partner-built Zoom plugin for Claude, records this among the drift notes from its validation of Zoom's Rivet samples. One receiver is singled out as having limitations that need explicit handling, and that receiver is `AwsLambdaReceiver`.